When several settings levels could determine whether Claude is on in Slack, the closest level that actually sets a value wins. The same holds for the environment that sessions run in, the policy for channels with a Slack guest, and the choice of model. In the Anthropic Terraform provider, `anthropic_beta_claude_tag_slack_workspace` reports these four as `enabled`, `environment_id`, `guest_policy` and `model` inside `settings`.

```hcl
output "environment" {
  value = data.anthropic_beta_claude_tag_slack_workspace.main.settings.environment_id
}
```